Idle compaction is a feature described in the Claude changelog on claude.com that summarizes a long conversation after it has been left unused. It applies to conversations of 200K tokens or more that have been idle for about an hour. Once the conversation is summarized, and if the prompt cache has expired, the user's next message sends the summary instead of the whole conversation. A conversation needs to meet both conditions, the 200K-token size and the idle period of about an hour, to be summarized this way.